**Planning memo: three delivery routes for an organization-owned Claude Enterprise plugin**

To: platform team
Re: how new versions reach members while content scanning is on

Our plugins have `owner.type` set to `organization`, so we manage them through the Plugins API, and their installation settings control who can use them. The open question is how content gets in.

The marketplace, the container a plugin lives in, sets the options through its source. A `manual` organization marketplace takes uploads from claude.ai or the API. A `github`, `gitlab` or `public_git` marketplace synchronizes from a repository that its owner connected, and its plugins cannot receive uploads or be deleted through the API. Members can have personal marketplaces as well, but API uploads cannot go to those.

Every route creates a new version that cannot be altered afterwards. `latest_version_id` records the newest version and `served_version_id` records what members get. For an unpinned plugin, the route decides when the second pointer moves:

| Route | Effect on the served version |
| --- | --- |
| API upload | Normally served at once. |
| Saved in claude.ai or stored by a Git synchronization | Might wait for its content scan, stored while the served version stays the same; otherwise served at once. |
| Published by a member or administrator | Served and pinned when the publish goes through. |

Two risks follow from the table. Immediate serving can leave members without the plugin during the scan and after a failed one. Publishing pins the plugin, and a pinned plugin cannot be unpinned; later API uploads and Git synchronizations are then stored but not served until someone chooses them.

Waiting is not limited to unpinned plugins. A version saved in claude.ai can wait on a pinned plugin, and member-owned plugins wait the same way for claude.ai saves and Git synchronizations.